Claude's text_editor tool, which lets Claude make targeted edits to specific portions of text, is implemented in two steps: the developer provides the tool in API requests and then handles the tool use responses. The tool's name is:

```
text_editor
```

At Anthropic's announcement on March 13, 2025, it was available on the Anthropic API, Amazon Bedrock and Google Cloud's Vertex AI.